The in-process pattern keeps claiming and execution together in a self-hosted Claude Managed Agents (beta) deployment. Whichever worker claims a session goes on to run that session's tool calls itself. Those calls take place in one working directory that is shared, not in a separate sandbox. The other option for where sessions run is sandbox per session.